# Compliance API on Claude Platform on AWS and Claude Models on Google Cloud

Organizations on Claude Platform on AWS and on Claude Models on Google Cloud (Anthropic managed) complete only the first Compliance API setup step, which is enabling it. That step starts activity recording. Neither kind of organization creates a Compliance Access Key or an Admin API key for the Compliance API, and both read the Activity Feed with their cloud credentials.

| | Claude Platform on AWS | Claude Models on Google Cloud (Anthropic managed) |
| --- | --- | --- |
| Role for the Console route | Admin role | `roles/claude.admin` IAM role |
| How to enable | **Compliance API** toggle on the Claude Console Compliance page, or a call to Update Compliance Settings with AWS credentials | Open the Claude Console from the Google Cloud console, then turn on the **Compliance API** toggle on the Compliance page |
| Credentials for the Activity Feed | AWS credentials | Google Cloud credentials |

On AWS, two IAM actions cover two separate jobs. Enabling requires `UpdateComplianceSettings` on `Resource: "*"`, and this holds whether you use the toggle or the call. Reading the feed requires that the calling principal have `ListComplianceActivities`.

On Google Cloud, the detail to get right is the URL. Send Activity Feed requests to the base URL without the workspace, with this path added to the end:

```
/v1/compliance/activities
```